Checking signatures is the operator's job ahead of each install or upgrade of an MCP tunnel in Claude Enterprise. None of the deployment tools does it: Docker, Argo CD and Helm all skip the check. There are three signed items to examine, each signed by Anthropic's release workflow. They are the Helm chart, the proxy image named `tunnel-gateway`, and the image named `tunnel-client`.